**What kind of analysis can I do with Datarails FinanceOS in Claude?**

Three kinds of analytical work appear in the connector's listing on Claude's plugin marketplace. First, you can discover the business metrics that your organization has defined and check their health. Second, you can aggregate and filter raw finance tables. Third, you can profile data quality. You ask for these in plain language, and the Datarails FinanceOS connector is read-only, so none of them creates, modifies or deletes financial data in Datarails. Tools in the listing with matching names include `list_business_metrics`, `start_aggregation_by_id` and `profile_numeric_fields`.